# Worked example: whose video gets attached after a late join

Suppose a web app built on the Zoom Video SDK joins a session where Ana has her camera on and Ben has his camera off. The app's own user, Cho, also has a camera on. This example follows the Video SDK for Web navigation guide in the partner-built Zoom plugin of Anthropic's knowledge-work-plugins repository.

That guide condenses the SDK into a short route. The starting point is `ZoomVideo.createClient()`. The media stream is fetched after the join and not before. Media work goes through `stream.` methods, features are reached with `client.getXXXClient()`, and events are handled via `client.on()`. The app has therefore already created `client`, joined, and obtained `stream` from `client.getMediaStream()`.

Next it collects everyone with `client.getAllUser()` and saves `client.getCurrentUserInfo().userId` as `currentUserId`. Each user is tested against `user.bVideoOn && user.userId !== currentUserId`.

| User | `user.bVideoOn` | `user.userId !== currentUserId` | Result |
|---|---|---|---|
| Ana | true | true | Video attached |
| Ben | false | true | Skipped, camera off |
| Cho | true | false | Skipped, current user |

Only Ana passes both checks, so these two lines run once, with `user` set to her:

```javascript
const element = await stream.attachVideo(user.userId, VideoQuality.Video_360P);
container.appendChild(element);
```

`attachVideo` takes the participant's ID and a quality value, here `VideoQuality.Video_360P`. Awaiting it yields an element, and `container.appendChild(element)` adds Ana's video to `container`, the page element that holds the videos.